`anthropic-skills:<name>` became the naming pattern for skills synced from claude.ai into Claude Code cloud sessions with version 2.1.269, released on September 11, 2026. The change brought these names in line with Claude Desktop. The bare skill name, without the `anthropic-skills:` prefix, kept working on one condition: nothing else could be using that name.

```text
anthropic-skills:<name>
```